**Can a Managed Agents vault send a scheme other than `Bearer`?**

It cannot. A token that a Claude Managed Agents vault supplies to an MCP server always arrives as `Authorization: Bearer <token>`, and no credential field exists for picking a different authorization scheme. Switching credential types changes nothing, because the behavior is shared by both MCP vault credential types, `mcp_oauth` and `static_bearer`.